**Coming from other plugin systems, I expected an Agent Skill for Claude to need a JSON manifest. Where does its metadata actually go?**

It goes at the top of `SKILL.md`, the one file that every Agent Skill requires. The file opens with YAML frontmatter, a block set between two `---` lines, and that block must hold two fields: `name` and `description`. Ordinary Markdown follows it. The standard template uses a title, an `## Instructions` section with clear, step-by-step guidance for Claude to follow, and an `## Examples` section with concrete cases of the Skill in use:

```markdown
---
name: your-skill-name
description: Brief description of what this Skill does and when to use it
---

# Your Skill Name

## Instructions
[Clear, step-by-step guidance for Claude to follow]

## Examples
[Concrete examples of using this Skill]
```

Replace the bracketed placeholders with your own guidance.